**Choosing a model for long agentic tasks when prompts target Claude Opus 4.8**

A team with working Claude Opus 4.8 prompts may need a model for complex agentic coding, for enterprise work, or for agent tasks that stretch over a long horizon. Claude Opus 5 was built for that kind of work, and long-horizon agentic tasks are where it is especially strong. The team can begin with its existing Claude Opus 4.8 prompts, because Claude Opus 5 handles them well without changes.